Two user messages can carry the same sentence and affect an agent's token allowance differently. Sent as plain text with no tool results, "Also check the Dockerfile." opens a new agentic turn with a fresh budget, although today earlier turns' history keeps counting while it stays in the context.

```json
{ "role": "user", "content": "Also check the Dockerfile." }
```

Sent alongside a tool's output, the sentence simply continues the turn already under way. In the Claude API's beta task budgets feature, the presence of `tool_result` blocks is what separates these cases.